**`preferredNotifChannel: "auto"` over SSH in Claude Code**

`"auto"` is the default value of Claude Code's `preferredNotifChannel` setting, and it is the value to keep when you want desktop notifications in Ghostty, Kitty, or iTerm2 over SSH outside tmux. Versions before Claude Code v2.1.326 need an explicit value instead: set `preferredNotifChannel` to `"iterm2"`, `"kitty"`, or `"ghostty"` on the machine running Claude Code. iTerm2 additionally requires you to enable forwarding in its alert settings. For an earlier version with Kitty, the entry in `~/.claude/settings.json` is:

```json
{
  "preferredNotifChannel": "kitty"
}
```